PanOS MCP supports staged commits and read-only inspection, according to its listing in the Claude marketplace on claude.com. The plugin is for controlling Palo Alto Networks PA-Series firewalls and Panorama with AI, and these two capabilities are named alongside its 117 tools across 16 modules. The listing states them in one sentence: "Supports staged commits and read-only inspection."